**`count_tokens` can reject a conversation with edited history**

`count_tokens`, the Claude API's token-counting endpoint, is able to return the history-editing 400:

```
messages.N.content.M: Invalid `signature` in `thinking` block. The block is bound to a different conversation. ...
```

The meaning is the same as on a message request to a model with the check, such as Claude Fable 5.2: the system prompt, tool list or an earlier message changed after that thinking block was produced. Code that calls `count_tokens` on conversations containing thinking blocks should be ready to handle this response.